The `edgartools-sec-data` skill in anthropics/cwc-workshops tells the agent to be defensive, because the `edgartools` API surface evolves. If an attribute or method isn't there, the agent should inspect the object, or fall back to `filing.text()` with targeted searching and note the fallback in its output. The skill also says to be polite to EDGAR by keeping requests to what is needed, and states that the library caches everything within the session.

```python
dir(obj)              # inspect the object
help(obj)
text = filing.text()  # fallback: search the plain text
```